Claude for Manufacturing, Anthropic's plugin of skills for manufacturing plants, is designed to run on scheduled data exports, and its README states that "Freshness is a headline." In practice, when an export has gone stale, the user learns this at the top of the output, not in a footnote. The README's own example is an export that stopped running three weeks ago.